A newsletter editor notices that one writer's charts sit inside a full box, while charts made with `/create-viz` are open at the top and right. She asks how to reproduce the lighter look and the saved file.

The create-viz skill in Anthropic's Data Analyst plugin ends its Python template this way, where `plt` is `matplotlib.pyplot` and `ax` is the chart's axes object:

```python
ax.spines['top'].set_visible(False)
ax.spines['right'].set_visible(False)

plt.tight_layout()
plt.savefig('chart_name.png', dpi=150, bbox_inches='tight')
plt.show()
```

Spines are the lines that border the plot area. The template hides the top and right ones under the comment "Remove chart junk". It then calls `plt.tight_layout()` and saves a PNG at a `dpi` of 150 with `bbox_inches='tight'`. The name `chart_name.png` is a stand-in, since the skill asks for a descriptive file name.